**MCP design principles: easy to build and highly composable**

Two design principles of the Model Context Protocol (MCP), specification version `2026-07-28`, concern servers. The first is that servers should be extremely easy to build: host applications handle complex orchestration, servers focus on specific, well-defined capabilities, and simple interfaces minimize implementation overhead. The second is that servers should be highly composable: each provides focused functionality in isolation, and multiple servers can be combined because the shared protocol makes them interoperable.